**Briefing: questions and answers on the Pyright LSP plugin**

*What is Pyright LSP?*
It is a plugin listed in the Claude marketplace. It adds a Python language server to Claude Code for type checking and code intelligence.

*Whose type checker does it use?*
The checker is Pyright, which comes from Microsoft. The marketplace listing calls it a high-performance Python static type checker, where "static" means that the analysis is done without executing the code.

*How many installs has it had?*
The marketplace listing for Pyright LSP showed 109,778 installs.

*Is it suited to a big codebase?*
The listing says that Pyright is designed for performance and that it can analyze large Python codebases efficiently. That statement is the listing's own description of the tool.

*When does the language server start?*
After the plugin has been installed, activation is automatic and happens when the user opens Python files.

*What does Claude do with Pyright's output?*
By the listing's account, Claude will draw on Pyright diagnostics, the checker's reports about the code, to identify type errors. The listing adds that the same diagnostics are used to provide more accurate code suggestions.